# How to Check an MCP Implementation Before Release

These five checks apply to clients and servers built on the Model Context Protocol (MCP), specification 2026-07-28. MUST marks a requirement, SHOULD a recommendation and MAY an option.

1. **Read context from each request.** On the server, confirm that capabilities, protocol version and client identity come from the `_meta` field of the request being handled. Every request supplies this metadata, and a server MUST NOT depend on earlier requests over the same connection to establish it.

2. **Inspect the stdio process lifecycle.** On the client, find the code that launches and ends the stdio process. A single task, thread or conversation SHOULD NOT serve as the boundary of that process's lifetime.

3. **Match authorization to the transport.** With an HTTP-based transport, the implementation SHOULD conform to MCP's Authorization framework. With STDIO it SHOULD NOT follow that framework and takes credentials from the environment instead. Custom authentication and authorization strategies are allowed when client and server negotiate them.

4. **Test the default schema dialect.** MCP validates with JSON Schema. Give your validator a schema that has no `$schema` field and verify that it applies JSON Schema 2020-12. Support for 2020-12 is mandatory, and it is the RECOMMENDED dialect.

5. **Test an explicit dialect.** A schema MAY name another dialect through `$schema`, as this draft-07 schema does:

```json
{
  "$schema": "http://json-schema.org/draft-07/schema#",
  "type": "object",
  "properties": {
    "name": { "type": "string" }
  },
  "required": ["name"]
}
```

If the implementation supports draft-07 or any other dialect beyond 2020-12, it SHOULD document that support.